**A friend told me the Wyndham plugin for Claude compares prices as well as amenities, and that it includes things like extended stays and rooms that allow dogs. Did she get that right?**

She did. With the Wyndham Hotels and Resorts plugin for Claude, you can compare both hotel amenities and prices across Wyndham Hotels & Resorts' portfolio. The plugin's listing in the Claude marketplace describes that range as running from affordable hotels and airport stays to beach resorts, extended-stay options, pet-friendly rooms and business accommodations. Extended stays and pet-friendly rooms, the two your friend mentioned, are both named there. The comparison is described as covering Wyndham's own portfolio of hotels.